`"value": null` is the instruction that clears an override in a workspace rate limit update, sent through Claude's Rate Limits API (Admin API, unavailable on Claude Platform on AWS). An override is a limit stored on the workspace itself. Once it is cleared, the workspace inherits the organization's value for that limiter type again.

```json
{ "limits": [{ "type": "output_tokens_per_minute", "value": null }] }
```

If the workspace has no override for the named type, the entry changes nothing. Omitting the type has a different result: an existing override remains stored.